Deepgram's Claude workflows, as described in Anthropic's case study, all ran on the same skills and MCP infrastructure. At Deepgram a skill is a reusable solution saved as a SKILL.md file in the shared deepgram/agents repository, and MCP is the Model Context Protocol, which connects Claude Code to systems such as Slack, Asana, GitHub and Grafana. The case study said these workflows expanded Deepgram's capacity to build and support its voice AI products across engineering, research, and customer support.